Midway through building a Ruby seed-catalogue assistant with Claude Code, a developer sees the app's Claude API calls come back 401. "Can't you just refresh the login yourself?" she asks Claude Code.

It's better that she does it. The `anthropic` Ruby gem, through at least version 2.22.0, doesn't renew an `ant auth login` sign-in, and `ant models list` is the command that does. With the Bash sandbox on, however, Claude Code's own run of that command can't save the new token, and she may then have to sign in again. Claude Code should ask her to type the command at the prompt, with the leading `!`:

```
! ant models list
```

If that fails, she signs in again the same way:

```
! ant auth login
```

No API key is needed, because the sign-in is still good.